**Q: Auto mode rejected a tool call and my hook returned `retry: true`, but nothing was retried. I thought that flag always worked. What happened?**

It doesn't apply to every denial. In the TypeScript Claude Agent SDK, the `PermissionDenied` hook fires when auto mode denies a tool call, and that includes denials made without a classifier verdict. Your callback can log the denial or tell the model that it may retry. However, Claude Code ignores `retry: true` for no-verdict denials, so if the denial came without a classifier verdict, the flag had no effect even though your hook ran.

You can still log those denials from the same callback. `PermissionDenied` is TypeScript-only and isn't among the hook events in the Python Agent SDK.